The ranges `10/8`, `172.16/12`, `192.168/16`, `100.64/10` and `fc00::/7` are discarded from a hostname's resolved addresses, together with loopback, link-local, metadata and the host machine's own addresses, even when the hostname was allowed. Resolution happens a single time, and the connection goes to the address that survived the filter. One condition shifts the duty: under `--parent-proxy`, the parent proxy must do the checking. The filter is run by srt-proxy, the standalone HTTP proxy of Anthropic's Sandbox Runtime.